**Change checklist: editing the policy of an existing AWS KMS key used with Claude**

Use this list when a customer-managed encryption key (CMEK) for Anthropic's Claude products is to be limited to named workspaces. The policy names workspaces by compartment ID.

**Gather the values**

- [ ] Your Anthropic organization ID.
- [ ] For each workspace that uses the key, its compartment ID. In the Claude Console, go to Data retention (https://platform.claude.com/data-controls/retention), pick the workspace from the dropdown menu at the top, and copy the **Compartment ID** under **Encryption key**.
- [ ] For a Claude Enterprise organization, the single compartment ID it has. Find it on your key in **Encryption keys**, on the Data and privacy page (https://claude.ai/admin-settings/data-privacy-controls) under **Organization settings** in claude.ai.

**Prepare the policy**

- [ ] Swap the current `AllowAnthropicCMEKCrypto` statement for this version, with the placeholders filled in:

```json
{
  "Sid": "AllowAnthropicCMEKCrypto",
  "Effect": "Allow",
  "Principal": {
    "AWS": "arn:aws:iam::915198916910:role/anthropic-cmek-client-us"
  },
  "Action": ["kms:Encrypt", "kms:Decrypt"],
  "Resource": "*",
  "Condition": {
    "StringEquals": {
      "kms:EncryptionContext:anthropic:org_uuid": ["<ORGANIZATION_UUID>"]
    },
    "StringEqualsIfExists": {
      "kms:EncryptionContext:anthropic:compartment_uuid": ["<COMPARTMENT_UUID>"]
    }
  }
}
```

- [ ] Confirm that no workspace using the key is missing from the compartment array.
- [ ] Check whether the key already protects data. If it does, the policy needs one additional statement, which is not reproduced in this list.

**Apply it in the AWS KMS console** (https://console.aws.amazon.com/kms)

- [ ] Open the key and select the **Key policy** tab.
- [ ] Click **Switch to policy view**, if it is shown.
- [ ] Click **Edit**.
- [ ] Replace the JSON with your prepared key policy.
- [ ] Click **Save changes**.